**An active Slack channel shows $0.00 of Claude Tag spend**

A channel where Claude has done work can still read $0.00 on the Claude Tag usage page. The page tracks each channel's spend against its limit for the current billing period and leaves out anything a promotional credit covered. To see what that work costs at list price, covered usage included, go to `claude.ai/analytics/claude-tag` and read the **Spend by channel** table.